**We store transcripts, thinking blocks included, and replay them later, sometimes from another account or on an older model. Any traps with Claude Fable 5.2?**

Three. First, thinking blocks from `claude-fable-5-2` work only in the account that produced them or in one linked to it.

Second, compatibility runs one way. No model released earlier reads Claude Fable 5.2's thinking blocks, and that includes Claude Fable 5.1. Claude Fable 5.2 does read the earlier models' blocks on the Claude API and, where offered, on Google Cloud Vertex AI.

Third, editing earlier turns invalidates thinking blocks, and Claude Fable 5.2 enforces that history-editing check for every account. On Claude Fable 5.1, edited history might or might not get a 400, so edits that went through there prove nothing about 5.2.